Lena builds a transcript summarizer on the Claude API and logs every prompt's size. None exceeded 200k, yet her usage report files some requests under `200k-1M`, and filtering for `0-200k` returns less than she expected. She suspects her logging is wrong.

Her logs may be fine. In the legacy Messages usage report, `GET /v1/organizations/usage_report/messages`, the `context_window` values `"0-200k"` and `"200k-1M"` label two classes of request and are not literal ranges. A request is classified by comparing its prompt size with its model's own long-context boundary, the same boundary that billing uses.

Where a model's boundary is below 200k, a prompt that exceeds it is reported under `200k-1M`, and a `0-200k` filter in `context_window[]` does not return it. Lena can leave that filter off and group by `context_window` to see both classes. New integrations should use `GET /v1/organizations/analytics/usage`.